# Lab exercise: getting Claude Sonnet 5.5 to consult its advisor

**Goal.** Have a `claude-sonnet-5-5` executor (the top-level `model`) ask a stronger advisor model for a plan, using the Claude API advisor tool (beta) and the Python SDK.

**Step 1: pick an advisor.** Sonnet 5.5 accepts `claude-mythos-5-2`, `claude-fable-5-2`, `claude-mythos-5-1`, `claude-fable-5-1`, `claude-mythos-5`, `claude-fable-5`, `claude-opus-5-6`, `claude-sonnet-5-6`, `claude-opus-5-5`, `claude-opus-5` or `claude-sonnet-5-5`. Opus 4.8, 4.7 and 4.6, Sonnet 5 and Sonnet 4.6 return a 400, as does Opus 5.6 when the organization doesn't meet its data retention requirement.

**Step 2: ask in the prompt.** Sonnet 5.5 rejects forced `tool_choice`, so the request for advice goes in words.

```python
messages = [{"role": "user", "content":
    "Consult the advisor on the plan first, then refactor the scheduler module."}]
response = client.beta.messages.create(
    model="claude-sonnet-5-5",
    max_tokens=4096,
    betas=["advisor-tool-2026-03-01"],
    tools=[{"type": "advisor_20260301", "name": "advisor",
            "model": "claude-opus-5-5"}],
    messages=messages,
)
messages.append({"role": "assistant", "content": response.content})
```

Prompting is likewise the route for `claude-opus-5-6`, `claude-sonnet-5-6`, `claude-opus-5-5`, `claude-fable-5-1`, `claude-mythos-5-1`, `claude-fable-5-2` and `claude-mythos-5-2`, which all reject forced `tool_choice`.

**Step 3: confirm the call.** Look for an `advisor_tool_result` block. Every advisor that Sonnet 5.5 accepts answers with `content` of type `advisor_redacted_result`, carrying `encrypted_content` and `stop_reason`. Reading `.text` there gets nothing. You cannot read the payload; the last line of the code keeps it in the history for replay.

**Variation.** In a new conversation, change the executor to `claude-fable-5-1` or `claude-mythos-5-1`. The Opus 5.5 advisor is no longer valid, since these executors accept only `claude-mythos-5-2`, `claude-fable-5-2`, `claude-mythos-5-1` or `claude-fable-5-1`.